# Troubleshooting Claude Tag setup and launch

These entries cover the setup page at `claude.ai/admin-settings/claude-tag`, where an Owner on a Team or Enterprise plan turns on Claude Tag (Claude in Slack channels).

**The Buy usage credits step never appeared.**
Setup shows it only to organizations that are on a Team or self-serve Enterprise plan, pay by card in US dollars, and hold no usage credits. Any other organization won't see it.

**I clicked Skip instead of Buy now.**
Channel work draws from the organization's usage balance, so buy credits at `claude.ai/admin-settings/usage` before the team begins tagging Claude.

**Launch Claude Tag can't be clicked.**
If the step lists public channels from your paired workspace, the button waits until at least one is selected. Claude joins the selected channels at launch.

**The launch step lists no channels.**
Launch anyway, then add Claude from Slack:

```text
/invite @Claude
```

**I need Claude in a private channel.**
Run the same `/invite @Claude` command inside that channel. It also adds Claude to further channels after launch.

**My launch choices vanished.**
Leaving the page before launch keeps the workspace pairing and discards what you chose on the launch step. Make the choices again and click **Launch Claude Tag**. A successful launch shows **You're set**, Claude starts answering mentions in the paired workspace, and **Done** takes you to the admin page.

**Members didn't get the getting-started DMs.**
On the admin page, find **Let people know they can talk to Claude**, select **Notify members now**, and confirm. The row changes to **Members notified** after the DMs go out. If you paired a whole Slack Enterprise Grid, this row doesn't exist and launch sends no DMs.